Radio station interns use an internal tool that rewrites press releases as one-line headlines. Its developer feels the task is too simple to deserve any deliberation, and he has spent an afternoon hunting for the switch that stops Claude Opus 5.5 from reasoning before it answers.

No such switch exists on this model. Claude Opus 5.5 uses adaptive thinking, in which the model decides how much to think, and it is always on and can't be turned off. The control available to him is the effort parameter, which steers thinking depth. On the Claude API, effort defaults to `medium` for `claude-opus-5-5`, so his headline requests have been running at `medium` whenever they left the parameter unset. To change how deeply the model thinks about a headline, he adjusts effort.